**The per-customer spend cap in Linked billing**

In Linked billing, part of the Claude Platform OAuth beta, the spend cap is a monthly ceiling on what an app can bill one customer. Each customer sets their own, and the approval page words it as a "monthly spend limit." Whether it's required depends on the app's status. Under **Testing**, **In review**, or **Not approved**, a cap is mandatory and can't exceed $50 USD. After the app goes live, a cap is optional and has no practical maximum.